**Q: Added `speed: "fast"` to a Claude Opus 4.6 request on Claude Models on Google Cloud (Anthropic managed) and got a 400. Would upgrading to Claude Opus 5 fix it?**

The 400 is expected: Claude Opus 4.6 with `speed: "fast"` returns that error on Claude Models on Google Cloud (Anthropic managed). Claude Opus 5 isn't the fix, because its fast mode exists only on the Claude API, in Messages and Managed Agents, and not on this platform.

The models with fast mode in Messages API requests here are Claude Opus 5.5, Claude Fable 5.2 and Claude Mythos 5.2. Claude Opus 5.5 takes the field on a plain Messages request without the `fast-mode-2026-02-01` beta flag. For any model beyond those five, fast mode on this platform is unconfirmed, so test before counting on it.